# How to choose a hook for four jobs in the Claude Agent SDK for TypeScript

A hook is code that runs when a named event occurs in a session. Releases 0.3.219 to 0.3.238 of the Claude Agent SDK for TypeScript extended four hook events, and each suits a different job.

**To react when a permission prompt is waiting,** use a Notification hook on version 0.3.233 or later. That release made Notification hooks fire for pending permission prompts on the SDK path, which matched what the interactive REPL already did.

**To give auto mode more information about a finished tool call,** use a `PostToolUse` hook on version 0.3.236 or later and return `hookSpecificOutput.classifierContext`. The value is a short note, asserted by the host application, about the tool call's result. The auto mode permission classifier reads the note alongside that result.

**To suppress the original prompt from a `UserPromptExpansion` hook,** set `suppressOriginalPrompt` in the hook output. Version 0.3.238 added the field there, matching `UserPromptSubmit`, whose output already had it.

**To notice a new working directory,** listen for `DirectoryAdded`. Version 0.3.219 added this lifecycle hook event to the control protocol, and it fires when a new working directory is registered mid-session.

An application that relies on all four behaviors needs at least version 0.3.238, because `suppressOriginalPrompt` on `UserPromptExpansion` arrived last of the four.